RBAC authorization and purge protection are both mandatory on an Azure Key Vault that stores a customer-managed encryption key (CMEK) for Claude Platform or Claude Enterprise. The vault properties `enableRbacAuthorization` and `enablePurgeProtection` must each read `true`. A purge protection value of `false` or `null` means you have to turn the setting on before you continue. Doing so is permanent, since purge protection can't be turned off again.